**My Slack connector lost its login while I'm controlling Claude Code from my phone. Where's the `/mcp` panel so I can sign back in?**

You won't find it there. When you drive a local Claude Code session over Remote Control, the feature that links the Claude mobile app or claude.ai/code to a session on your computer, the `/mcp` panel isn't available from the app or the web for authenticating a claude.ai connector. Get the authorization link from a terminal on the machine where the session runs, for instance over SSH:

```bash
claude mcp login "claude.ai Slack" --no-browser
```

Then open the claude.ai link it prints on the device you're actually holding and complete the authorization there.